**Serious is not the same as unanticipated**

A single serious adverse event (SAE) that was expected and matches a trial's known risks remains an SAE and nothing more. Likewise, a departure from the protocol that neither adds risk nor touches participant rights falls outside the category of unanticipated problems, which is reserved for unexpected, research-related or possibly related events suggesting greater risk than was known. Both exclusions come from the clinical-trial-protocol skill in Anthropic's anthropics/life-sciences repository, under "Not Unanticipated Problems" in protocol Section 8.4.